# Decision guide: ways to reach Claude in Excel and PowerPoint

Anthropic's article "Advancing Claude for Excel and PowerPoint" describes several routes to Claude inside the two applications.

**If the organization wants to sign in with Claude accounts,** both add-ins, Claude for Excel and Claude for PowerPoint, can be accessed that way. When the article was published, all Mac and Windows users on paid plans could use the improved communication between the two add-ins in beta, and skills were available in Excel and PowerPoint on all paid plans.

**If the organization already runs an LLM gateway** (a gateway for large language model traffic), it can route add-in traffic through that gateway to Claude models running on one of three platforms:

- Amazon Bedrock
- Google Cloud's Vertex AI
- Microsoft Foundry

Anthropic frames this choice between account and gateway as meeting customers "where their compliance posture already lives."

**If the organization is a Microsoft 365 Copilot customer,** Claude also powers Agent Mode natively inside Excel. With Agent Mode, those customers can build, edit, and analyze workbooks side by side with Copilot.

Cloud platform availability was one of three updates in the announcement. The other two were conversation context shared across open Excel and PowerPoint files, and skills, which are workflows saved as one-click actions, inside the add-ins. Anthropic said that these updates allow Claude to move between tasks, spreadsheets, and slides, letting users work more efficiently and at higher quality without explaining things again at each step.